**I've been scoring "instruction following" and "output quality" as one number for our reporting Agent Skill. A colleague says to split them. Why?**

Your colleague is right, because the two dimensions ask different questions. Instruction following measures whether Claude follows the Agent Skill's instructions accurately. It fails when, for example, Claude skips validation steps or uses the wrong libraries. Output quality measures whether the Skill produces correct, useful results. It fails when, for example, generated reports have formatting errors or missing data. One looks at how Claude carried out the work and the other at what came out. For your reporting Skill, record whether the prescribed steps and libraries were used, then separately record whether the report is complete and properly formatted.